**Asking a user to pick from a list in an MCP form**

Priya maintains a Model Context Protocol (MCP) server for a catering company. Her order form asks for a menu choice as free text, and people type "veg", "Vegetarian" and "no meat pls". She wants a fixed list of choices instead.

MCP's `elicitation/create` form, through which a server asks the user for non-sensitive information in the client, supports this. In schema version 2026-07-28, four current enum schemas cover fixed choices, and two questions select among them: does the user pick one value or several, and does each option need a display title?

| | Titled options | No titles |
|---|---|---|
| One value | `TitledSingleSelectEnumSchema` | `UntitledSingleSelectEnumSchema` |
| Several values | `TitledMultiSelectEnumSchema` | `UntitledMultiSelectEnumSchema` |

One readable menu name per order means `UntitledSingleSelectEnumSchema` fits. Priya should skip the older `LegacyTitledEnumSchema`, which will be removed in a future version.